Adding a new language to a mobile app means touching string files, a locale table and a few tests. A developer hands that chore to an agent built on the Claude API and wants a script, not a person, to decide whether each trial run succeeded.

The fit is an eval that checks the end state programmatically. Each task runs in a disposable workspace, and the script inspects what remains afterwards:

- The tests pass.
- The diff applies cleanly.
- Expected files, rows or values exist, such as the new string file and the locale row.
- Nothing off-limits was touched, such as the release configuration.
- Step and tool-call counts stayed within budget.

These checks score the workspace instead of the agent's own account of its work. A rubric or pairwise judge is reserved for qualities that code cannot see, such as readability.